**Skip the check in Claude Tag's Connect a gateway dialog**

**Skip the check** is an option in Claude Tag's Federated agent access that connects a gateway without running the connection check. Select it, enter a **Reason for skipping**, and click **Connect without the check**. Use it only if the gateway can't be reached from the internet yet or can't accept a token for your **Control subject** yet. Never use it for a gateway that might accept tokens for a subject outside your organization. To run the check later, remove the gateway and connect it again.